Plugins and private marketplaces are the distribution mechanism for Claude Code skills and hooks across an organization. In the approximate rollout order of the Claude Academy AI-native SDLC playbook, they come directly after hooks and skills, the two things they distribute, and directly before managed MCP, which gives central control of the agent's tool surface.